Shell commands requested by the model should not inherit the program's API credentials, and Anthropic's orchestration mode example (Claude API, Python SDK, `claude-opus-5-6`) removes them before each local bash call. Unsetting the two variables alone leaves a gap, because `~/.bashrc` could export them a second time, so the example skips that file too. The resulting invocation has this form:

```bash
env -u ANTHROPIC_API_KEY -u ANTHROPIC_AUTH_TOKEN bash --norc -c <command>
```

Removal of the variables comes from `env -u`, and bypassing the startup file comes from `--norc`.